Research and client data are kept apart when Claude prepares a client review. A query sent to the research platform contains only the topic, with no client information, and what comes back cannot stand in for an absent fact about the household, portfolio, plan or meeting, nor turn into a recommendation. Material recalled from memory, or found in a web search Claude ran on its own initiative, stays out, leaving a connected, vetted provider as the only outside source. Anthropic's Claude for Financial Advisors plugin places these limits on its `/pre-meeting` skill.